A video studio's assistant starts export jobs that take several minutes each. The developer keeps each conversation on a message thread in the Claude Messages API, and nearly every time an export finishes, the request that reports it comes back with a 404 error.

The cause is a mismatch in lifetimes. With async tools, a call can keep running while the conversation continues, and its outcome arrives afterward as a late result. A message thread, however, is short-lived. A call that takes minutes can outlast the thread, and the request carrying the late result then fails with a 404.

When most late results would meet that fate, as with these exports, the recommended approach is to send the conversation without `thread`. The studio's backend makes ordinary Messages requests that omit `thread` and delivers the export results there.